**Decision Guide: Is the PDF Viewer Plugin the Right Tool?**

The PDF Viewer plugin, published in Anthropic's anthropics/knowledge-work-plugins GitHub repository, provides a live interactive viewer for viewing, annotating and signing PDFs. Three questions help decide whether it fits a task.

**Do you need to see and mark the document, or only get its content?**
If the goal is a summary or extracted text, skip the plugin. According to its README, Claude can read PDF files natively, and that route is faster for pure ingestion. If you want to look at the pages, add markup and download an annotated copy, the task is the kind of interactive, visual workflow the plugin is meant for. Marking up a contract, filling a form with visual feedback, stamping an approval and placing a signature all fall in this group.

**Where is the PDF?**
Three kinds of location are supported:
- Local files are opened by their file paths in your working directory.
- arXiv papers can be given by `/abs/` URL, which auto-converts to the PDF.
- Any direct HTTPS PDF URL works, including ones from bioRxiv, Zenodo or OSF. For these, supply the PDF link rather than the landing page.

**What kind of signature is required?**
The `/pdf-viewer:sign` command places an image of a signature or initials on the page. That mark is visual only and is neither certified nor cryptographic. When a picture of a signature is enough, the command does the job. For a legally binding e-signature, the README directs users to a dedicated signing service instead.